**Our MCP server is behind an MCP tunnel and works, but nobody can sign in from Claude Enterprise. Our identity provider is internal only. Is that the cause?**

Very likely. When the OAuth authorization server (your identity provider) for an MCP server is reachable only from your own network, members can't complete sign-in from Claude. The tunnel route to the MCP server doesn't solve this by itself. You also have to send Claude's calls to the authorization server through the MCP tunnel.

You can skip that work when three things are all true of the authorization server: it's public, the endpoint URLs it publishes are public, and no source-IP allowlist on it blocks Anthropic. An internal-only provider already fails the first condition, so yours needs the tunnel setup.